Every release of a board-game tournament platform creates a fresh workspace in the company's Anthropic organization. The current workaround is fragile: an engineer logs in by hand, copies a token and pastes it into the build system, where it soon expires.

Automated workloads such as CI should not log in interactively to call Claude Platform's Admin API. They should use workload identity federation, in which the job presents an identity token (a JWT) and the SDK or `ant` CLI exchanges it for access. The setup needs a federation rule with `oauth_scope: org:admin` that targets a service account whose `organization_role` is `admin`.

This particular rule cannot be scripted: a human must create it in the Claude Console. Once it exists, the pipeline points at it with the federation environment variables and constructs its client with no arguments.